**Kubernetes, mid-restore of self-hosted Claude Managed Agents. Helm command for the server only, no sandboxes?**

Deploy just the server chart. Run this from the top directory of the old release's archive, where "old" means the release that the database backup came from:

```bash
helm upgrade cma-server kubernetes/server/chart --namespace cma-server -f cma-server-values.yaml --wait
```

The sandbox chart is a separate deployment that comes later, after you've corrected the restored records.

Autoscaling changes things. If you use it, the usual `helm upgrade` doesn't start servers that are stopped, and the restore procedure has you scale the server Deployment to zero replicas before swapping databases. In that case, start them with the separate two-step procedure for autoscaled servers.